A structured outputs schema can be accepted on your machine by the Claude Java SDK and then produce an error from the Claude API. One explanation is a bad constraint value, for instance a `"format"` value that structured outputs doesn't support. The keyword `"format"` can get through while its value goes unexamined, because the SDK's local schema validation, which runs without a request, looks for unsupported constraint keywords and leaves constraint values unchecked.